**Q: Just got the Python MCP tutorial client running. How do I start a fresh conversation without restarting, and how do I get out?**

Type `clear` to start over and `quit` to leave. In the chat loop of the Model Context Protocol (MCP) Python client tutorial, `clear` empties `self.messages`, the list that holds the conversation sent to Claude, and prints a confirmation. Reaching end of input, which Python signals with `EOFError`, exits the loop just as `quit` does. Submitting an empty line does nothing except bring the prompt back.

```python
if query.lower() == "quit":
    break
if not query:
    continue
if query.lower() == "clear":
    self.messages.clear()
    print("\nConversation cleared.")
    continue
```

Because the query is lowercased before comparison, `QUIT` and `Clear` work too.